**`whisper-node` in the Zoom RTMS local Whisper example**

`whisper-node` supplies the `Whisper` class in the local transcription example of the Zoom plugin's RTMS skill, which loads it as `new Whisper("base.en")`. The example works in batches instead of streaming. Audio is appended with `Buffer.concat`, transcribed once the buffer length reaches `BUFFER_SIZE`, and cleared with `Buffer.alloc(0)`.

```javascript
import { Whisper } from "whisper-node";
const whisper = new Whisper("base.en");

let audioBuffer = Buffer.alloc(0);
const BUFFER_SIZE = 16000 * 10; // 10 seconds at 16kHz

client.onAudioData(async (buffer, timestamp, metadata) => {
  audioBuffer = Buffer.concat([audioBuffer, buffer]);
  if (audioBuffer.length >= BUFFER_SIZE) {
    const transcript = await whisper.transcribe(audioBuffer);
    console.log(`[Whisper]: ${transcript}`);
    audioBuffer = Buffer.alloc(0);
  }
});
```